**To renew my MCP tunnel's server certificate I planned to rerun all the install-time openssl commands, CA included. Helm chart, `setup.enabled: false`. Good plan?**

Skip the CA step. Reuse the existing certificate authority and do not regenerate it. Without programmatic access there is no renewal CronJob, so work from the `mcp-tunnel/` directory you kept after install: create a signing request, sign it with the existing CA for 90 days, and update the Secret.

```bash
export TUNNEL_DOMAIN=YOUR_TUNNEL_DOMAIN_HERE
openssl req -new -key data/tls.key -out /tmp/server.csr \
  -subj "/CN=${TUNNEL_DOMAIN}"
openssl x509 -req -in /tmp/server.csr \
  -CA data/ca.crt -CAkey data/ca.key -CAcreateserial \
  -out data/tls.crt -days 90 -extfile data/tls.ext

kubectl -n mcp-tunnel create secret generic mcp-tunnel-cert \
  --from-file=tls.crt=data/tls.crt --from-file=tls.key=data/tls.key \
  --dry-run=client -o yaml | kubectl apply -f -
```

The proxy hot-reloads the certificate from the Secret mount. MCP tunnels on Claude Platform are in research preview.